`agents.create` and `sessions.create` divide the configuration of a code reviewer in Claude Managed Agents (beta). In this TypeScript example the agent call receives `model`, `system` and `tools`. The session call receives `environment_id`, `async_tools`, `title` and `resources`, and it points at the agent by ID and version. `environment` is an environment created earlier.

```typescript
const agent = await client.beta.agents.create({
  name: "Code Reviewer",
  model: "claude-opus-5-6",
  system: "You are a senior code reviewer.",
  tools: [
    {
      type: "agent_toolset_20260401",
      default_config: { enabled: true, permission_policy: { type: "auto" } },
      configs: [
        { name: "web_fetch", enabled: false },
        { name: "web_search", enabled: false },
      ],
    },
  ],
});

const session = await client.beta.sessions.create({
  agent: { type: "agent", id: agent.id, version: agent.version },
  environment_id: environment.id,
  async_tools: { type: "enabled" },
  title: "Code review session",
  resources: [
    {
      type: "github_repository",
      url: "https://github.com/owner/repo",
      mount_path: "/workspace/repo",
      authorization_token: process.env.GITHUB_TOKEN,
      checkout: { type: "branch", name: "main" },
    },
  ],
});
```